**Decision guide: when to use the J.P. Morgan Asset Management (55ip) connector**

An advisor can work through four questions to decide whether the J.P. Morgan Asset Management (55ip) connector, found in the Claude marketplace on claude.com, suits the job at hand.

**1. Are you already a 55ip client?**
This question comes first because it can settle the matter. The connector, which develops and analyzes personalized, tax-aware portfolio transition scenarios, is available only to existing 55ip clients. If the answer is no, the remaining questions do not apply.

**2. Does the portfolio contain appreciated or legacy holdings?**
Holdings that have risen in value carry embedded gains, which are gains that have not yet been realized through a sale. The marketplace listing suggests 55ip for this case, to assess how such a portfolio may move toward a new strategy while potential tax consequences are managed.

**3. Do you need to see more than one tax-budget scenario?**
If so, the listing recommends reviewing multiple potential scenarios. The comparison shows how different estimated levels of realized capital gain could affect the proposed transition. These levels are estimates.

**4. Is a client conversation coming up?**
An advisor who is preparing for one can generate a personalized Tax Transition Proposal, which helps illustrate the transition scenarios for the client. The existing workflow also allows the advisor to turn the results into a PDF.

A yes to the first question, together with a yes to any of the other three, matches a use that the listing itself describes.